# Troubleshooting permission policies in Claude Managed Agents

These entries cover permission policies, the settings in Claude Managed Agents (beta) that control which tool calls can run.

**I tightened the agent's policy, but a session still runs calls unchecked.**
Policies live in the agent's `tools` configuration. You set them at creation and can change them by updating the agent, but that update applies only to sessions created afterward. A running session holds on to the toolset configuration it started with. Update that session's tools to change its policies.

**MCP calls wait for approval, although I set no policy.**
This is the default. In the API, MCP toolsets default to `always_ask`, while the agent toolset and custom tools default to `always_allow`. To change the behavior, set `default_config.permission_policy` on the `mcp_toolset` entry.

**The same tool configuration behaves differently on Amazon Bedrock.**
Bedrock fills in missing policies differently. An agent toolset or MCP toolset that a request sends without a permission policy receives `auto`, where the server allows, denies or asks about each call. If `auto` isn't available, the toolset receives `always_ask`.

**I'm not sure my MCP toolset points at the right server.**
Compare two strings. The `mcp_server_name` on the toolset must match the `name` of a server in `mcp_servers`. This Python SDK pair matches, and its tools run without confirmation:

```python
mcp_servers = [
    {"type": "url", "name": "github", "url": "https://mcp.example.com/github"},
]
tools = [
    {
        "type": "mcp_toolset",
        "mcp_server_name": "github",
        "default_config": {"permission_policy": {"type": "always_allow"}},
    },
]
```